Questions about tap-target hierarchy, nonlink clicks, overlapping components or competing CTAs (calls to action) can be examined in Microsoft Clarity through element-based click maps and through area maps. Interpreting the first kind of map against the second for those four subjects is what the Clarity Insights Skills - Automations.app plugin on the Claude marketplace assigns to its clarity-element-area-disambiguation skill.